Preparing for a credit committee, a bank analyst wants to see how a borrower's sales, profitability and business lines have been moving. The first four figures of the S&P Global earnings-preview-beta report template, found in the plugin in anthropics/financial-services, cover that ground, and each is sourced to S&P Capital IQ. Figure 1 charts Quarterly Revenue & Diluted EPS. Figure 2, beside it, shows Margin Trends as gross and operating percentages. Figure 3 is a full-width chart of Revenue Growth y/y (%), meaning year over year. Figure 4 is a table, Business Segment Revenue, listing each segment's latest-quarter revenue in $M, its % of total and its y/y change, with the change color-coded through the `pos` and `neg` classes. These figures open the part titled "Financial & Competitive Analysis".